Two teaching assistants are adapting an agent for different student projects. One of them, Henrik, has a debugging tip that applies to every project and another that applies to just one. He needs to know which instruction files the agent reads each time and which depend on the project chosen.

Anthropic's archived Long-Horizon Coding Agent Demo, made for AWS re:Invent 2025, settles this with the `PROJECT_NAME` variable. It selects three files under `prompts/{PROJECT_NAME}/`: `BUILD_PLAN.md` is loaded as the build plan, `EXAMPLE_TEST.txt` as test guidance, and `DEBUGGING_GUIDE.md` as debugging context. Two shared files, `prompts/system_prompt.txt` and `prompts/DEBUGGING_GUIDE.md`, are always loaded, whatever the project.

Henrik's general tip therefore fits in the shared `prompts/DEBUGGING_GUIDE.md`, and the narrow one fits in that project's own `DEBUGGING_GUIDE.md`.